Windows users who set up an Anthropic MCP tunnel have a PowerShell version of the certificate generation step available in the MCP tunnels quickstart. Claude is directed to offer it to them, because the OpenSSL commands written out for generating the CA and the server certificate target Linux and macOS. That direction is part of the mcp-tunnels plugin's `/create-docker-mcp-tunnel` command.